**A substitute shell tool and automatic permission checks**

Rashid's team runs shell commands on a remote build machine rather than locally. They wrote their own MCP (Model Context Protocol) tool for it and swapped it in for Claude's usual command runner. Rashid wanted to know whether the automatic permission review would treat the substitute like the original.

In the Claude Agent SDK for TypeScript, `toolAliases` can put an MCP tool in place of `Bash`, the tool that runs shell commands. Version 0.3.348 changed auto mode to check such a tool in the same way as it checks `Bash`.

Rashid therefore moves his app to 0.3.348 or newer and keeps the alias. With auto mode on, calls to the MCP tool that stands in for `Bash` get the `Bash` treatment. The change covers a tool that `toolAliases` puts in place of `Bash`, under auto mode.